**`tool_use_result` and `parent_tool_use_id` as checkpoint filters (Python)**

`tool_use_result` and `parent_tool_use_id` are attributes of a `UserMessage` in the Python Claude Agent SDK that help you identify file checkpoints. A checkpoint is a prompt you send to start a turn, and user messages carrying tool results also have a UUID that isn't a checkpoint. Take `message.uuid` only when it exists and both attributes are `None`. The UUIDs reach the stream when the options include `extra_args={"replay-user-messages": None}`.

```python
if (
    isinstance(message, UserMessage)
    and message.uuid
    and message.tool_use_result is None
    and message.parent_tool_use_id is None
):
    safe_checkpoint = message.uuid
```